**`client.on` and `client.off` in Component View**

`client.on(event, handler)` subscribes to an event in Component View, the embeddable mode of the Zoom Meeting SDK for Web, and `client.off(event, handler)` unsubscribes. The events include 'connection-change', 'user-added', 'user-removed', 'user-updated', 'active-speaker' and 'video-active-change'. For 'connection-change', `payload.state` is one of 'Connecting', 'Connected', 'Reconnecting' or 'Closed'.

```javascript
client.on('connection-change', (payload) => {
  console.log('Connection:', payload.state);
});

client.off('connection-change', handler);
```